`Anthropic\Aws\Client` is the PHP SDK class for Claude Platform on AWS, the Anthropic-operated access to Claude through AWS. Installation uses `composer require anthropic-ai/sdk aws/aws-sdk-php`. The constructor takes the named arguments `awsRegion` and `workspaceId`, and it can be called empty when `AWS_REGION` and `ANTHROPIC_AWS_WORKSPACE_ID` are in the environment.

```php
$client = new Anthropic\Aws\Client(awsRegion: '...', workspaceId: '...');

// with both values in the environment
$client = new Anthropic\Aws\Client();
```